**We have a BAA with Anthropic and HIPAA readiness is turned on. Does it cover Claude Desktop if we point it at Claude Platform on AWS?**

It does not. Anthropic's BAA doesn't cover Claude Desktop on Claude Platform on AWS, nor on Claude Models on Google Cloud (Anthropic managed), even with HIPAA readiness enabled. Keep protected health information (PHI) out of sessions that use either provider.

Be careful with the similar names when configuring Claude Desktop on third-party (3P). Those two providers send conversations to Anthropic and are distinct from Amazon Bedrock and Google Cloud's Agent Platform. On Bedrock and Agent Platform, a HIPAA-compliant solution needs a BAA with your cloud service provider and a review of any MCP servers, and data sharing on Agent Platform gives Anthropic access to prompts and responses.